Take a Claude Enterprise customer with five linked organizations that wants the Compliance API. Five separate setup steps aren't needed, because enabling it a single time applies to all five together. The person who takes that step is the primary owner. If the customer is under Centralized Management, the step belongs to a parent organization owner.